**Is there a way to look at Flourish client data from inside Claude?**

Yes. The Claude marketplace has a listing called Flourish Financial, at claude.com/marketplace/plugins/flourish-financial, whose tagline reads "Securely access and analyze Flourish client data from Claude". The connection runs through the Flourish MCP Server, which supplies the tools that Claude calls to work with that data, such as flourish_get_user and flourish_list_users. The listing page carries an "Add to Claude" link, and it describes financial advisors as the people the server is built for.